**Migration note: your MCP server is getting a new address**

When a team relocates a remote Model Context Protocol (MCP) server that a Claude Managed Agents (beta) agent uses, two values deserve attention: the `url` in the agent's `mcp_servers` entry and the `mcp_server_url` on the vault credential. A vault is a registered collection of credentials attached to a session, and its `static_bearer` or `mcp_oauth` credential is chosen by URL. Both values must point to the same server.

Suppose the credential still reads `https://mcp.example.com/tools` and only the agent's `url` is edited. Before comparing, the platform lowercases scheme and host on both URLs and removes default ports and trailing slashes.

| New `url` on the agent | Old credential still matches? |
| --- | --- |
| `https://MCP.example.com/tools` | Yes, host casing is ignored |
| `https://mcp.example.com:443/tools` | Yes, the default port is stripped |
| `https://mcp.example.com/tools/` | Yes, the trailing slash is stripped |
| `https://mcp.example.com/v2/tools` | No, the path differs |
| `https://eu.mcp.example.com/tools` | No, the subdomain differs |
| `https://mcp.example.com:8443/tools` | No, the port is non-default |

The last three rows are real moves, and each needs a credential whose `mcp_server_url` refers to the new location. Without one, nothing matches and the connection is attempted unauthenticated. A server that demands authentication then causes a `session.error` event of type `mcp_authentication_failed_error`.

That error type has two other causes to rule out after a migration: the server rejected the attached vault's credential, or an OAuth token refresh failed. On Amazon Bedrock, AgentCore Gateways replace server URLs.